Searching an error's text for a phrase such as "rate limit" is the wrong way to classify a failed Claude API request in TypeScript. The message can be logged for a person to read, but branching logic should not depend on its wording. What identifies the failure is the error's class: `@anthropic-ai/sdk` supplies typed exceptions, such as `Anthropic.RateLimitError`, which a handler recognizes with `instanceof`.

```typescript
function report(error: unknown) {
  // Branch on the class, never on the wording of error.message
  if (error instanceof Anthropic.RateLimitError) {
    console.error("Rate limited - retry later");
  } else if (error instanceof Anthropic.APIError) {
    console.error(`API error ${error.status}:`, error.message);
  }
}
```